Before answering a posting, a freelance data analyst likes to gather context: the job's details, her messages, her own profile and some sense of rates. She wants to know what information Claude could pull up for her.

The Upwork plugin for Claude lists many lookup tools, whose names use `get_` or `list_` after the `upwork__` prefix. Those closest to her needs are `upwork__get_job_posting`, `upwork__get_messages`, `upwork__get_profile` and `upwork__get_rate_insights`.

Further lookups are named for accounts and agencies (`upwork__get_account`, `upwork__list_accounts`, `upwork__get_agency`), for drafts and uploads (`upwork__get_draft`, `upwork__get_upload_status`) and for invitations (`upwork__list_client_invitations`). One more, `upwork__get_tool_help`, is named for help with tools. These lookups sit in a plugin that connects Claude directly to Upwork and that freelancers such as the analyst use to find work, submit proposals and track jobs.